**Multiple tool calls in one response (Claude API)**

Multiple tool calls are possible within a single Claude response. Each call is expressed as its own tool use block, the block Claude uses to ask the developer's code to run a function. Given a calculator tool and the question "What's 10 + 10 and what's 30 + 30?", Claude might send two separate tool use blocks, one for 10 + 10 and one for 30 + 30. Each block has a unique ID.